Viewing the comments on a Claude artifact is an event that the Claude API's compliance activity feed tracks under its own type. The entry points to the artifact through `claude_artifact_id` and, if the version is known, gives the version whose comments were served in the optional `claude_artifact_version_id`. The object is `ClaudeArtifactCommentsViewed`, and filtering by its type, `claude_artifact_comments_viewed`, lists these views:

```
GET /v1/compliance/activities?activity_types[]=claude_artifact_comments_viewed
```